What happens, a packaging engineer asks, if someone damages the small file that records which command-line tool version ships inside the Python wheel? He wants proof that the build stops before it starts downloading anything.

In claude-agent-sdk-python, `build_wheel.py --skip-sdist` reads the pin from `_cli_version.py` and then chains into `download_cli.py`. A valid pin in the `verify` skill's sandbox looks like this:

```python
__cli_version__ = "2.1.208"
```

The skill has him break that file inside the sandbox in four ways: rewrite it to a moving tag, rewrite it with single quotes, fill it with garbage, or delete it. In each case, the skill says, the build must fail before any subprocess is spawned. Since the sandbox's stub `curl` and `bash` log every call to the `$MARKER` file, he can check there that neither was run.